Auto mode in Claude Code on Windows changed how it treated some git installations in version 2.1.349, released December 16, 2026. When `git` came from Cygwin or MSYS2, auto mode assumed that you had uncommitted work rather than checking. Putting Git for Windows first on `PATH` let auto mode check the actual state.